Token counting is one example of a feature whose support should be verified before an Amazon Bedrock application changes endpoints to reach Claude Opus 5.6. A change is needed when the application calls `bedrock-mantle` and that endpoint's supported models leave out Claude Opus 5.6. The alternative is `bedrock-runtime`, which covers the `InvokeModel` and `Converse` APIs and takes the model ID `global.anthropic.claude-opus-5-6`.